A Claude Enterprise organization that wants to list only the invites for certain roles can choose from five role names: `user`, `owner`, `primary_owner`, `membership_admin` and `managed`. These go in `roles[]`, a repeatable filter on the Claude API's List Invites endpoint, `GET /v1/organizations/invites` (beta organization API). Values such as `developer` and `billing` belong to the list for Console and API organizations instead.

```bash
curl -G https://api.anthropic.com/v1/organizations/invites \
    -d 'roles[]=owner' \
    -d 'roles[]=membership_admin' \
    -H 'anthropic-version: 2026-10-21' \
    -H "Authorization: Bearer $ANTHROPIC_API_KEY"
```